A two-person studio that makes escape-room booking software wants to shut off the containers that let Claude read room availability. One founder once started a second copy from the same folder under a different project name, and neither remembers whether it still exists.

For a Docker Compose install of an MCP tunnel in Claude Enterprise, run this in the deployment directory once the tunnel's connectors are removed. It stops the tunnel client and then removes the containers:

```bash
docker compose stop tunnel-client && docker compose down
```

To find the forgotten copy, run `docker compose ls -a`. For each other project listed from this directory, repeat the stop command with `-p <name>` after both uses of `docker compose`:

```bash
docker compose -p <name> stop tunnel-client && docker compose -p <name> down
```

Any daily renewal of the install also comes off the host's schedule.